**I want to propose an MCP Working Group. Someone told me an Interest Group has to sponsor it first. True?**

Under SEP-1302 (created 2025-08-05, Final), no. That proposal, which defined Working Groups and Interest Groups for Model Context Protocol (MCP) governance, did consider requiring every Working Group to be owned or spawned by a "sponsor" Interest Group, so the community could see ideas progress more clearly. It decided against the requirement for two reasons: it would have added a new layer of governance, and leaving it out matched how the less formal groups already operated. Input from an Interest Group was described as a welcome justification for creating a Working Group, but not a required one. The SEP is a historical record, so later changes are not reflected in it.